Conversation deletion and renaming are available on Anthropic's consumer products, such as Claude Free and Claude Pro. These controls let a user remove a conversation with Claude or give it a new name, and both can be used at any time. They work on the web version of Claude (claude.ai), in the Claude for iOS app and in the Claude for Android app, with slightly different steps on each platform.